`offline_access` is the scope that keeps members connected under **Tunnel OAuth configuration**, the Claude Enterprise setting that holds OAuth values on an MCP tunnel connector. Add it to **Requested scopes** when the authorization server's metadata lists it. That field holds the scopes that Claude requests at sign-in, separated by spaces:

```
openid docs:read docs:write offline_access
```